A new analyst at a retail company, Greta, wants the tips under Claude Code's spinner gone. She sets `spinnerTipsEnabled` to `false` in her user file, then in the project file, then in the local file, and finally passes it with `--settings`. The tips remain each time.

Her organization's managed settings set `spinnerTipsEnabled` to `true`. Managed settings are what an organization deploys through a `managed-settings.json` file, an MDM policy, or server-managed settings, and they are the highest precedence level. The managed value overrides user, project, and local settings as well as the `--settings` flag.

No edit to her own files will turn the tips off. Greta runs `/status` in Claude Code to see which managed source applies, then asks her administrator to change the managed value.